At a recruiting agency, interviews scheduled on Zoom are often changed or called off, and the operations analyst wants the scheduling system to keep Zoom in step. Once a meeting exists, the Zoom Meetings API addresses it at `/meetings/{meetingId}`. The partner-built Zoom plugin for Claude records the operations in its meetings reference in `anthropics/knowledge-work-plugins`:

```
GET    /meetings/{meetingId}         meeting
PATCH  /meetings/{meetingId}         meetingUpdate
DELETE /meetings/{meetingId}         meetingDelete
PUT    /meetings/{meetingId}/status  meetingStatus
```

The system fetches an interview with `GET`, sends changes with `PATCH`, and removes a cancelled one with `DELETE`. Updating the meeting's status is a fourth operation that differs in two ways: the path ends in `/status`, and the method is `PUT` where the ordinary update uses `PATCH`. The names on the right are operation IDs, and every path follows `https://api.zoom.us/v2`.